When a Claude API user asks for "opus 4.5", the right reply gives the ID together with a warning. The model is deprecated and retires on 2027-01-22, so `claude-opus-5-6` (Claude Opus 5.6) should be suggested as its replacement. The ID itself is `claude-opus-4-5`, for Claude Opus 4.5. That date does not govern Amazon Bedrock or Claude Models on Google Cloud (Google managed), which keep separate schedules.